# Error types and logging in the Zoom Video SDK for web

Errors raised by the Zoom Video SDK for web carry a type, which code can read from `error.type`. The troubleshooting guide in the Zoom plugin for Claude (anthropics/knowledge-work-plugins) defines seven of these types, each with a meaning and a common cause.

Three of them point at how the application calls the SDK. `INVALID_OPERATION` means an operation was duplicated, commonly by calling the same method twice. `INVALID_PARAMETERS` means the parameters were wrong, as with a bad user ID. `IMPROPER_MEETING_STATE` means the client is not in a meeting, which usually reflects a call made at the wrong lifecycle stage.

Two relate to the connection. `INTERNAL_ERROR` signals that the service is unavailable, typically because of network issues, and `OPERATION_TIMEOUT` signals that the operation timed out, typically on a slow connection.

The remaining two concern what is allowed. `INSUFFICIENT_PRIVILEGES` indicates that host or manager rights are needed and the caller is not authorized. `OPERATION_LOCKED` indicates a locked property, commonly because the feature is disabled.

For more detail than the type gives, the guide suggests turning on SDK logging at debug level:

```javascript
const loggerClient = client.getLoggerClient({
  level: 'debug'
});
```

It also suggests checking event flow by printing the payloads of four events, registered through `client.on()`:

```javascript
['connection-change', 'user-added', 'user-removed', 'peer-video-state-change'].forEach(event => {
  client.on(event, (payload) => {
    console.log(`Event: ${event}`, payload);
  });
});
```